Priya coordinates volunteers for a food bank and keeps the shift roster as a table in Notion. She wants each new sign-up to appear automatically as one more line in that table.

In the Notion API, a row is a page whose `parent` has the type `data_source_id`. The reference in the notion-api skill of Anthropic's claude-tag-plugins repository says to use this parent when creating rows. The reason lies in how databases are built: a database is a container, and each of its data sources owns a schema and rows.

Priya first calls `GET /databases/{id}` and takes the ID from `data_sources[].id`. She then sends `POST /pages` with the row's `properties` and this value as `parent`:

```json
{"type": "data_source_id", "data_source_id": "..."}
```

The parent is set once at creation and cannot be changed via the API.